Developers who want the full Claude Platform while building with AWS, with Anthropic as the operator of the service, have a specific option. Anthropic says that new features and betas typically, though the word allows exceptions, reach it on the day they reach the native Claude Platform. This Anthropic-operated option is named Claude Platform on AWS.